**Reusing a replaced `refresh_token` in Claude Platform OAuth**

A `refresh_token` on a `billing:attribution` connection, the kind that bills a customer's Claude organization, is replaced by a new one at each refresh. If the replaced token is sent again more than 30 seconds later, Claude Platform OAuth (beta) revokes the connection's tokens. The revocation covers all of them, including the access token that is currently in use.